One character distinguishes `claude-haiku-4-5-20251001` from `claude-haiku-4-5@20251001`, and it shows which format is in use. Both name Claude Haiku 4.5, a model from before the Claude 4.6 generation. The hyphenated form is the Claude API's. The form with `@`, which follows `claude-{name}-{major}-{minor}@{YYYYMMDD}`, belongs to Claude Models on Google Cloud (Google managed). That platform's difference is limited to these earlier models; for the 4.6 generation and later it matches the Claude API's format.